Writing a failure plan for a university's shared research assistant, a developer wants to know how far a cutoff by Anthropic could reach and what would still work during one. The university is on Enterprise Frontier Safeguards (beta), where flagged activity arrives as a Safety Case for its own staff to review.

The plan needs two scenarios. A suspension can be as narrow as one user or user profile, and the Safety Case can name the user profile if the assistant sends one with its messages. Messages sent with a user profile yield Safety Cases only when the workspace has a Case bucket, the storage that receives readable cases. In the wide scenario, the whole organization is suspended and the Safety Cases API refuses your key.

Either way, ask the Anthropic account team for access back, and respond to the Safety Case too if it is open.